Chad Kunsman of Gusto's AIT Cloud Engineering team works in short, twenty-minute bursts: endpoint investigations, log audits, connector management and doc ingestion across MCP servers. In Anthropic's August 2026 article he called Claude Code's classifier-based auto mode "the better choice than bypass permissions and far faster than permission prompts," citing its prompt injection protection and its check that actions line up with the request. When a session touches production infrastructure (Terraform, AWS, direct POST calls against live APIs), he switches to accept edits and verifies each tool call by hand, weighing time saved against how catastrophic a mistake would be.